An advisor with three reviews tomorrow prepares them all in one sitting. She wants a say before anything lands permanently in her library, but she doesn't want to be stopped with the same question three times.

The `/pre-meeting` skill in Anthropic's Claude for Financial Advisors plugin tells Claude to ask before the first save to the portfolio analytics platform (for example BlackRock Advisor Center) and to save only with her agreement. The reason is permanence: the plugin has no tool that deletes a saved portfolio, so it stays in her library, and like every other write in the plugin it waits for her approval. The question comes once per conversation, not once per save. After she agrees, later saves in that same conversation go ahead without asking, and the closing message still names each one.